"Quick Probes" is step 6 of the Contact Center iOS preflight runbook in the partner-built Zoom plugin for Claude. It lists three checks for a Zoom Contact Center integration. The engagement context/status APIs should return valid values. The start/end flow should work once, end-to-end, for the target channel. Listener callbacks should fire on switch and end events without stale state.